**Is my tool connected to its UI?**

The sign that an MCP tool is linked to an MCP App, meaning interactive UI for a Claude conversation, is a `_meta` object at the end of the tool's entry that names a resource with a `ui://` URI, such as `ui://quickstart/dice` for the quickstart's `roll_dice` tool. To look for it on a local server, ask the server to enumerate its tools over HTTP, accepting both JSON and event-stream replies. The JSON-RPC method for that is `tools/list`:

```bash
curl -sS -X POST http://localhost:3000/mcp \
  -H 'Content-Type: application/json' \
  -H 'Accept: application/json, text/event-stream' \
  -d '{"jsonrpc":"2.0","id":2,"method":"tools/list","params":{}}'
```